Every morning a construction firm's Go job decides whether crane lifts can go ahead, using Claude and a weather tool. The programmer wants to see each reply as it arrives and needs a clear signal that the exchange is over.

The Claude Go SDK offers a tool runner (beta) that executes tool calls and keeps the conversation state. `NewToolRunner` takes a slice of tools and a `BetaToolRunnerParams` value, which wraps the request parameters and adds `MaxIterations` to bound the loop. Each `NextMessage(ctx)` call advances one step, and a `nil` message means the conversation is complete.

```go
runner := client.Beta.Messages.NewToolRunner(
	[]anthropic.BetaTool{getWeather},
	anthropic.BetaToolRunnerParams{
		BetaMessageNewParams: anthropic.BetaMessageNewParams{
			Model:     anthropic.ModelClaudeOpus5_6,
			MaxTokens: 1024,
			Messages: []anthropic.BetaMessageParam{
				anthropic.NewBetaUserMessage(anthropic.NewBetaTextBlock(
					"What's the weather in San Francisco?",
				)),
			},
		},
		MaxIterations: 10,
	},
)

for {
	message, err := runner.NextMessage(ctx)
	if err != nil {
		log.Fatal(err)
	}
	if message == nil {
		break // conversation complete
	}
}
```